A raw value such as '0.452' should be shown on a chart as '45.2%', and a currency amount of '1200000' should read '$1.2M'. Large counts are shortened in the same manner, so '2300' becomes '2.3K' and '1500000' becomes '1.5M'. These formatting conventions for percentages, currency and large numbers are written into the Python code template of create-viz, the visualization skill in Anthropic's Data Analyst plugin from the knowledge-work-plugins repository.